**`yes <id>` and `no <id>` bodies in a channel with permission relay**

`yes <id>` and `no <id>` are verdict messages in `webhook.ts`, the example Claude Code channel with permission relay, which forwards tool approval prompts for remote approval. When an allowed sender posts one, the server sends it to Claude Code as a verdict notification, and Claude never sees it. Any other body from an allowed sender goes to Claude as a channel event. Channels are in research preview and must be explicitly enabled in Team and Enterprise organizations. This TypeScript runs after the sender check:

```ts
const PERMISSION_REPLY_RE = /^\s*(y|yes|n|no)\s+([a-km-z]{5})\s*$/i

const m = PERMISSION_REPLY_RE.exec(body)
if (m) {
  await mcp.notification({
    method: 'notifications/claude/channel/permission',
    params: {
      request_id: m[2].toLowerCase(),
      behavior: m[1].toLowerCase().startsWith('y') ? 'allow' : 'deny',
    },
  })
  return new Response('verdict recorded')
}
```